Searching Microsoft Foundry for an Azure-hosted card and an Anthropic-hosted card of the same Claude model will not turn up two results. A model that supports both hosting options still has just one entry under **Discover** > **Models**, the catalog of the new Foundry portal. Hosting is settled while you deploy the model, and the setting that determines it is **Model version**.